**Code review: saving Managed Agents session files with the Anthropic Java SDK**

A pull request adds a routine that saves files from a Claude Managed Agents session. The variable `page` holds the result of a session-scoped `client.beta().files().list(...)` call (beta `managed-agents-2026-04-01`). The submitted version:

```java
for (var entry : page.autoPager()) {
    var download = client.files().download(entry.id());
    Files.copy(download.body(), Path.of(entry.filename()));
}
```

**Comment 1: local name.** The code writes to `entry.filename()`, a value picked by the agent or by whoever uploaded the file. Name the local copy by `entry.id()` and print the filename if a human needs it. A directory per session, made with `Files.createDirectories(Path.of("session_files", session.id()))`, gives the copies a home.

**Comment 2: unfiltered entries.** Files mounted into the session are listed together with the outputs. Entries that are not downloadable should be skipped using `entry.downloadable().orElse(false)`.

**Comment 3: the download call.** Calling `client.files().download(entry.id())` is correct, even though the listing used `client.beta().files()`. Wrap it in try-with-resources and pass `StandardCopyOption.REPLACE_EXISTING` to the copy.

**Comment 4: timing.** The caller lists files as soon as the session turns idle. Outputs may need a few seconds after that point before they show up, so this routine can miss them.

Revised loop:

```java
var outDir = Files.createDirectories(Path.of("session_files", session.id()));
for (var entry : page.autoPager()) {
    if (!entry.downloadable().orElse(false)) continue;
    try (var download = client.files().download(entry.id())) {
        Files.copy(download.body(), outDir.resolve(entry.id()), StandardCopyOption.REPLACE_EXISTING);
    }
    System.out.println(entry.id() + " " + entry.filename());
}
```